**Cache efficiency in the Claude Cookbook's Usage & Cost Admin API guide**

Cache efficiency is a percentage that the Claude Cookbook's Python example calculates from Messages Usage API data (the Admin API endpoint `usage_report/messages`). It divides cache read tokens, meaning previously cached tokens that were reused, by total input tokens and multiplies by 100. Total input tokens adds three counts: uncached input, cache creation and cache reads. Output tokens are not part of the formula. When the total is 0, the result is set to 0.

```python
total_input_tokens = total_uncached_input + total_cache_creation + total_cache_reads
cache_efficiency = (
    (total_cache_reads / total_input_tokens * 100) if total_input_tokens > 0 else 0
)
```

Each `total_` variable is a sum over all time buckets in the response.